# Five mistaken assumptions about Claude API OpenTelemetry destinations

A *destination* tells the Claude API which OTLP endpoint should receive its OpenTelemetry spans and how to authenticate there. These assumptions lead to setup errors.

**"My OpenTelemetry Collector works with its defaults."** The Collector's OTLP/HTTP receiver listens on port 4318 unless you change it. The Claude API requires an OTLP/HTTP endpoint that takes protobuf encoding at an HTTPS URL on port 443. Either set the receiver to accept HTTPS on 443 or place a load balancer or reverse proxy ahead of it.

**"The OTLP endpoint URL should end in `/v1/traces`."** The API adds that suffix for you. Enter the base HTTPS URL only. A path prefix is fine, as in `https://gateway.example.com/otlp`.

**"An IP address is as good as a name."** The **OTLP endpoint URL** field calls for a hostname, not an IP address.

**"`roles/claude.user` is enough to edit destinations on Google Cloud."** On Claude Models on Google Cloud (Anthropic managed), your IAM role decides. `roles/claude.user` permits viewing destinations with the API. Opening the Console and adding or changing destinations comes with `roles/claude.admin`.

**"Setup ends when I save."** Two verification steps follow. Saving opens the destination's page in the Claude Console, where **Send test** produces a message stating that the test span was received or describing the delivery failure. After that, look in your observability platform for the `anthropic.test` span.